Claude Tag, the AI agent that investigates production alerts in Carvana's Slack channels, is credited in Anthropic's case study with a drop in alerts at the online car retailer. Alert volume in the retail science channel declined 56%. The case study ties the decline to Claude Tag helping teams address recurring root causes, where before they had repeatedly cleared the same alerts.